Rule R1, "Output structure", in the English language arts reference of Anthropic's `k12-lesson-differentiation` skill reads: "1 cohesive teacher-facing differentiation plan + 3 pure student-ready materials. NEVER 3 hybrid per-level lesson plans." The teacher plan covers all levels in a single document. The student materials are for students only and contain no teacher notes, look-fors or rationale. The file names the hybrid pattern, three per-level documents that each mix teacher notes and student tasks, as a specific failure mode.